**Q: `stop_reason: "schema_enforcement_failed"` on a thread. Keep the response or toss it?**

Leave it out. That stop reason, or an `error` event if you're streaming, means Claude's output never matched its schema. On a Messages API message thread (beta, header `message-threads-2026-08-12` on every request), where the server stores the conversation between turns, the API might not store such a response. The SDK's thread helper, on the other hand, can keep it.

If you wrote the thread loop yourself and it uses a schema or strict tools, handle the case right away rather than continuing and waiting for a 404. Skip the response when you update your own conversation history, then start a new thread from that history with `"thread": {"type": "create"}`.